The formula reference of the comps-analysis skill (market-researcher plugin, anthropics/financial-services) lists seven Excel statistical formulas for summarizing a range of peer-company values. They cover the simple mean, the median, the 25th and 75th percentiles, the maximum, the minimum and the standard deviation. `QUARTILE` takes 1 as its second argument for the 25th percentile and 3 for the 75th.

```excel
=AVERAGE(range)          // Simple mean
=MEDIAN(range)           // Middle value
=QUARTILE(range, 1)      // 25th percentile
=QUARTILE(range, 3)      // 75th percentile
=MAX(range)              // Maximum value
=MIN(range)              // Minimum value
=STDEV.P(range)          // Standard deviation
```